**Bundling a model, instructions, and tools**

For the Claude Cookbook data analyst, which runs on `claude-sonnet-5-5`, most of the quality of the output comes from the system prompt. That prompt is paired with a model and a set of tools in one definition, which Claude Managed Agents calls an agent. A `metadata` dictionary is optional and is omitted below. Python code builds the definition with `client.beta.agents.create`:

```python
agent = client.beta.agents.create(
    name="cookbook-data-analyst",
    model=MODEL,
    system=ANALYST_SYSTEM_PROMPT,
    tools=[
        {
            "type": "agent_toolset_20260401",
            "default_config": {
                "enabled": True,
                "permission_policy": {"type": "always_allow"},
            },
            "configs": [
                {"name": "web_search", "enabled": False},
                {"name": "web_fetch", "enabled": False},
            ],
        }
    ],
)
```